A machine learning engineer who just joined a small startup inherits a copy of the Text-to-SQL cookbook from Anthropic's claude-cookbooks repository. She wants to know where its evaluation decides which model is tested and which questions it gets.

The answer is `promptfooconfig.yaml`, which the README calls "the heart of our evaluation setup." This configuration file for Promptfoo defines four sections:

- Prompts are imported from the `prompts.py` file and are designed to test various aspects of language model performance.
- Providers sets which Claude model or models are used.
- Tests holds the test cases, with their inputs and expected outputs.
- Output specifies the format and location of the evaluation results.

The model choice is under Providers, the test cases are under Tests, and the prompt text lives in `prompts.py`.